**Checking that an MCP edit tool really changed a document**

To confirm that a text replacement took effect, a developer testing a Python Model Context Protocol (MCP) server can read the document back right after editing it. In the Claude Academy example, that means running `edit_document` and then running the read tool, `read_doc_contents`, again to look at the new text. Following one tool run with another in this way is chaining operations, which the Python MCP SDK's MCP Inspector allows.